**Q: We haven't hooked up Jira or Slack, so I assume the product-legal plugin is unusable for us until we do?**

That assumption is mistaken. The practice profile, the configuration file that the plugin's cold-start-interview skill writes in Anthropic's claude-for-legal project, lists three integrations and gives each one a fallback for when it is unavailable.

Without a launch tracker (Jira, Linear or Asana), you paste or link PRDs, meaning product requirements documents, directly for each review. If document storage (Drive or SharePoint) is missing, review memos are saved locally, and the seed documents, your past launch reviews, are pulled manually. When Slack is unavailable, triage replies are delivered inline instead of being posted.

After connecting something later, re-check with `/product-legal:cold-start-interview --check-integrations`.